**Endpoint for self-hosted Managed Agents queue state?**

*Need the work queue state for one self-hosted environment. REST path, SDK methods, CLI?*

For a self-hosted Claude Managed Agents environment (beta), send `GET /v1/environments/{environment_id}/work/stats`. The response describes the state of that environment's work queue. The equivalents by language are:

| Client | Call |
| --- | --- |
| Python, TypeScript, Ruby | `client.beta.environments.work.stats()` |
| Go, C# | `client.Beta.Environments.Work.Stats()` |
| Java, Rust | `client.beta().environments().work().stats()` |
| PHP | `$client->beta->environments->work->stats()` |
| `ant` CLI | `ant beta:environments:work stats` |

Run the call from your monitoring tooling, outside the worker host, using your organization API key.